A podcast host tool produces chapter lists as JSON through the Go SDK. Its output limit was set just above the longest list ever seen, and on Claude Sonnet 5.6 the developer wants to know if that margin still holds.

It is too tight. With structured outputs or strict tool use, a Claude Sonnet 5.6 response can consume more output tokens than it actually returns, so the visible JSON understates what the limit has to cover. The guideline is to allow roughly twice the expected output, counting thinking as part of that output. If a chapter list plus its thinking is expected to take around 3,000 tokens, the limit should be about 6,000.

The parameter is `max_tokens` in the API, `MaxTokens` in Go and C#, and `maxTokens` in Java and PHP.